Parking operators license a signage-and-FAQ bot whose services are spread over several languages, all on earlier Anthropic SDKs for Claude on Amazon Bedrock (`bedrock-runtime`). The lead engineer wants one reference card for tagging each request with the operator it serves.

The tag is a user profile ID, which attributes a request to an end customer. Earlier `bedrock-runtime` SDK versions need `user_profile_id` added to the request body manually, with this option:

| SDK | Option |
|---|---|
| Python | `extra_body` |
| Go | `option.WithJSONSet()` |
| Java | `.putAdditionalBodyProperty()` |
| PHP | `extraBodyParams` |
| Ruby | `request_options: {extra_body: {...}}` |
| Rust | `.extra_field()` |
| TypeScript | `body` |
| C# | `MessageCreateParams.FromRawUnchecked()` |

The last two rows need a warning on the card. The TypeScript and C# options replace the entire body, so those services must supply all request fields alongside `user_profile_id`. In every language, the rest of the body stays unchanged.